A teaching assistant running a lab on a small grant asks how low the monthly cloud bill could go if the coding agent ran on a smaller, discounted container. The infrastructure README of anthropics/riv2025-long-horizon-coding-agent-demo, the archived AWS re:Invent 2025 demo, estimated an optimized configuration of 1 vCPU, 4 GB and Spot at about $53 per month, against about $105 for the default.

In that estimate, ECS Fargate Spot cost ~$35, EFS (50 GB) ~$15, Backup ~$2, CloudWatch Logs with 3-day retention ~$1, and Secrets Manager ~$0.40. The savings came from compute and logs, while storage, backup and the secret stayed the same. The README's cost-optimized example matches those settings:

```bash
cdk deploy \
  -c useFargateSpot=true \
  -c cpu=1024 \
  -c memory=4096 \
  -c logRetentionDays=3
```